**Choosing between Claude Opus 5.6 and Claude Mythos 5.2 without retention**

Both models are Covered Models, which require 30-day retention unless the organization qualifies for zero data retention, yet the path differs. For Claude Opus 5.6, the organization checks whether it is eligible, and not every organization is. Claude Mythos 5.2 stays unavailable without Anthropic's express authorization, as do Claude Mythos 5.1 and 5 and Claude Fable 5.2, 5.1 and 5. These are the rules for use under legacy zero data retention on the Claude API, the arrangement called Legacy ZDR.